A subtitle cleanup tool for film archives is pinned to a Claude model released before Claude 4.5. Its developer copied a check from a newer project that flags output cut short because the model ran out of room, but the check never fires on the older model.

The check looks for `model_context_window_exceeded`, the Claude Messages API stop reason that says Claude reached the model's context window limit. Availability depends on the model generation. On Claude 4.5 and later models, the API can return this value with no extra header. On earlier models it has to be enabled by adding a beta header to the request:

```
model-context-window-exceeded-2025-08-26
```

The subtitle tool therefore adds that beta header for as long as it stays on the older model. A response with this stop reason should be treated as truncated.